**Decision guide: can this deployment use strict tool use?**

Strict tool use (`strict: true` on a tool definition) makes Claude's tool inputs conform to the tool's JSON Schema. Four checks tell you whether it fits a deployment.

**1. Which model do you call?** Model choice does not rule the feature out. Strict tool use is available on every Claude model.

**2. Which API do you call?** The feature works through the Messages API, and the applicable endpoint is `/v1/messages`.

**3. Where do you run Claude?** All of these platforms support it:

- Claude API
- Amazon Bedrock
- Amazon Bedrock (bedrock-runtime)
- Claude Platform on AWS
- Claude Models on Google Cloud (Anthropic managed)
- Claude Models on Google Cloud (Google managed)
- Microsoft Foundry

**4. Which data handling terms do you depend on?**

| Requirement | Status | Condition |
| --- | --- | --- |
| Zero data retention (ZDR) | Eligible, qualified | Prompts and Claude's outputs are not stored. The JSON schema alone is cached, for up to 24 hours since last use. Restrictions apply to Covered Models. |
| HIPAA | Eligible | Protected health information (PHI) must not be included in tool schema definitions. |

A team with neither requirement can decide from the first three checks. A team that relies on ZDR should find out whether its model is one of the Covered Models, and should accept that schemas are cached for a limited time. A team that relies on HIPAA eligibility should go through every strict tool's `input_schema` and confirm that it contains no PHI.